Middle management in Anthropic's Enterprise AI Transformation Guide for Retail means category managers, digital marketing leads, store directors and customer service managers. The guide gives this group the role of bridging strategy and execution. These managers should identify high-value AI use cases in their own domains, drive adoption while maintaining quality standards, measure impact, and provide feedback that improves AI accuracy.